**Working through a problem before answering**

Some tasks go better when a model works through them before committing to a reply. Claude can do this in two stages: it writes out internal reasoning tokens one step at a time, and only afterwards gives the final response. Those intermediate tokens are commonly known as a chain of thought. Anthropic's name for the feature is extended thinking, and Claude Opus 5 uses an adaptive form of it by default.